A legitimate address is the only case in which you should allow another address range on the proxy of a Claude Enterprise MCP tunnel. The address in question is the one that the MCP server's hostname resolves to, checked on the proxy's host or, on Helm, from a pod in the cluster. IP validation itself stays on throughout. This is the handling for the proxy log message `IP validation failed`.